**Disconnect** followed by **Connect**, on a managed MCP server's page, is how a user changes to the identity provider's sign-in in Claude Desktop versions from 20.10192.0 up to but not including 20.24353.0, when **Auto-connect with your identity provider** (`oauth.enterpriseManaged`) is on. In those versions, a user who already signed in with a click keeps their own sign-in while it lasts. After the two clicks, Claude Desktop asks the identity provider first and opens the browser only if that sign-in doesn't work.